An inventory-forecasting team is switching a workspace from one Amazon S3 bucket to another. Their cleanup script deletes the old bucket and removes Anthropic's access as soon as the switch is saved.

That cleanup step runs too early. With customer-owned storage in Enterprise Frontier Safeguards (EFS, in beta), moving a workspace to a different bucket, or off EFS, doesn't take effect right away. After a move between two Amazon S3 buckets in one save or request, new Sealed Safety Data can still go to the old bucket for a while. Keep the old bucket and Anthropic's access to it. The move doesn't by itself send new data to Anthropic-managed storage.

In the Admin API, register and activate the new bucket, then send the attach request with its ID, updating `transcripts_storage` in that request if it names the old bucket. Detaching the old bucket first can send new data to Anthropic-managed storage.